Hana, a dental hygienist, uses Claude under her personal email address. An unwanted invitation to a Claude artifact (shared content made in Claude) arrived at her work address. She opened it while signed in to her personal account, reported it, and assumed it was cancelled.

It wasn't. When someone is signed in with a different address from the one invited, the report is made from the invitation page, using "Didn't expect this? Report this invitation." That blocks the sender's invitations to the account in use, here Hana's personal one. It doesn't decline this invitation, so it can still be accepted. To decline it, Hana signs in with her work address, the one the invitation was sent to, and reports it from the email or the invitation page.